Tomás works in procurement and is buying an AI service from an outside supplier. Asked to describe the danger of relying on that supplier, he types "Vendor risk" and moves on.

The aia-generation skill would count that as a bad entry. This skill drafts AI impact assessments within the ai-governance-legal plugin of Anthropic's claude-for-legal repository, and it calls "Vendor risk" circular. Its standard is that every risk be specific and tied to the design.

The skill's illustrative replacement points to a concrete contract problem. In that example, a vendor's terms permit training on API inputs by default, so unless the opt-out is confirmed in the agreement, customer support messages may be used to train the model. An entry written that way tells Tomás which term to look for and which data is exposed if the opt-out is missing.